**Free operations in the Files API**

Five Files API operations carry no charge: uploading files, downloading files, listing files, getting file metadata and deleting files. Cost arises when a file is used with a model. If a Messages request references an uploaded file by its `file_id`, the file content used in that request is priced as input tokens.